**Q: How many tools does Belvo MCP have, and what's there besides the data ones?**

Belvo's listing in the Claude marketplace shows 19 tools for the Belvo MCP connector. Sixteen fall into four groups identified by a name prefix: six fiscal tools (`fiscal_`), six open finance tools (`open_finance_`), two tools for Mexican IMSS records (`imss_`) and two for Brazilian INSS records (`inss_`). The other three carry none of those prefixes:

```
get_connection_link
list_connections
list_products
```

Two of the three names refer to connections, and the third refers to products. Adding these three to the sixteen prefixed tools gives the total of 19.